Environments in Claude Managed Agents are sandbox configurations that several agents can share. Suppose a team already has one and adds a second agent with `ant apply`. Describing the sandbox again in a new environment file would create another environment, so the team writes no such file and passes none to the command. Runtime code and a deployment file's `environment_id` both point at the sandbox through the identifier that it already has, its `env_...` ID.